`high`, one of the five effort levels that set how many tokens Claude spends, is the level for most intelligence-sensitive workloads on Claude Opus 4.8 outside coding and agentic work. On Claude Opus 4.7 it is described as the minimum for most intelligence-sensitive workloads. Moving away from it follows model-specific rules. Claude Opus 4.7 can use `medium` for cost-sensitive workloads, and `max` only if evals show measurable headroom at `xhigh`. Claude Opus 4.8 should go to `medium` or `low` only after evals confirm that quality holds there.